EVI is Hume AI's flagship voice-to-voice AI platform. According to Anthropic's Hume AI case study, it can detect nuances in a user's tone of voice, generate responses with appropriate emotional resonance, and support a wide range of personalities, accents, and speaking styles. Hume integrated Claude with EVI. Founder Alan Cowen said Claude's natural language capabilities and emotional intelligence "complement EVI's voice processing abilities perfectly."